**Q: A tutorial for the v2 session API in the Claude Agent SDK for TypeScript calls `receive()` on the session. Is that still the right method name?**

The tutorial predates a rename. Version 0.1.72 changed the V2 session method `receive()` to `stream()` for consistency with Anthropic SDK patterns, so code written against the earlier name needed that update.

The v2 session APIs were introduced in version 0.1.54 of the Claude Agent SDK for TypeScript to make multi-turn conversations simpler. That release added three functions: `unstable_v2_createSession`, `unstable_v2_resumeSession` and `unstable_v2_prompt`. They were released as experimental, and each name carries the `unstable_` prefix. A tutorial that uses `receive()` reflects the period from 0.1.54 up to the 0.1.72 change.